A command-based SSH connection in Claude Desktop starts over with no host when its identifier changes. The machines created for it don't stop, and Desktop remains able to connect to them. This happens because Desktop stores the connection's host under that identifier, which is the `id` of the entry in `sshHostCommands`. Valid values begin with a letter or digit, run to 64 characters at most, and use only ASCII letters, digits, `.`, `_`, and `-`. An `id` should be unique across both `sshHostCommands` and the related `sshConfigs` setting.